The security side effects of a database restore in self-hosted Claude Managed Agents are twofold. First, agent pauses set after the backup are lifted, including pauses that came from risk detection. Follow the "Keep a pause through a database restore" procedure unless you're sure that no agent was paused and no sandbox was force-stopped since the backup. Second, a restore can remove the credentials of workload authorization grants, so a deployment that uses grants should read the rollback rules for grants before starting.